Two colleagues are reviewing how their desk's AI-drafted initiation reports get made. One wants more depth on how the company is valued, and the other, an editor, wants to see the layout and final checks that the report follows.

In Anthropic's financial-services repository, the initiating-coverage skill has supplementary files for both, on top of its one reference file per task. For Task 3, valuation, references/valuation-methodologies.md gives a deep dive on DCF and comps (comparable companies), alongside references/task3-valuation.md. For Task 5, report assembly, two files support references/task5-report-assembly.md: assets/report-template.md gives the report structure, and assets/quality-checklist.md holds the quality checks. The first colleague should read valuation-methodologies.md in the references folder, while the editor needs the two files in the assets folder.